# Two ways Claude Code falls back from fast mode: rate limits and exhausted credits

Fast mode is a Claude Code configuration that runs supported models up to 2.5x faster at a higher per-token cost. A session can drop from it to standard speed for two different resource reasons, and recovery differs between them.

**The fast mode rate limit.** Fast mode has its own rate limits, separate from those for standard speed. Reaching one starts a cooldown: Claude Code falls back to standard speed and pricing without any action from you, and the `↯` icon turns gray. Fast mode returns by itself when the cooldown expires. A user who would rather have fast mode off than wait runs `/fast` again to disable it.

**Running out of usage credits.** On subscription plans, fast mode bills to usage credits only. If the credits run out mid-session, each rejected fast mode request is retried at standard speed and pricing, so work continues. No cooldown applies here. What you see depends on the kind of session:

* An interactive session displays "Fast mode disabled · Out of usage credits" and turns fast mode off. The saved preference is untouched, and `/fast` switches fast mode on again.
* In non-interactive mode with `--output-format stream-json`, and through the Agent SDK, the same text appears on the message stream as a `system` message whose subtype is `notification`. It is sent once per turn for as long as the credits are out, and fast mode remains on.